An aerial-survey firm's flight planner has a fallback line that returns `{"error": ...}` when Claude names a tool the Python code does not know. The loop serializes that dictionary like any other return value, so it never gets marked as a failure.

Anthropic's error-handling example for the Claude API avoids this by having the `run_tool` dispatcher raise for every failure, including an unrecognized name:

```python
def run_tool(name, tool_input):
    if name == "list_calendar_events":
        return {
            "events": [{"title": "Existing meeting", "start": "14:00", "end": "15:00"}]
        }
    raise ValueError(f"Unknown tool: {name}")
```

The hand-written loop calls `run_tool(block.name, block.input)` inside `try`. Its `except Exception as exc` branch builds a `tool_result` with `str(exc)` as `content` and `"is_error": True`, the flag that tells Claude the call failed. Replacing the planner's `return` with `raise` sends unknown names through that branch.